A landscaping franchise wants its quoting agent to retain what it learned about each yard from one visit to the next. The franchise is choosing between AWS and Google Cloud as its route to Claude, and would like the tools to execute on its own servers.

Persistent notes of this kind belong in a memory store, a resource that Claude Managed Agents (beta) attaches to a session. Combined with a self-hosted environment, that resource is unavailable on both candidates. Claude Platform on AWS rejects the request when the session is created. Claude Models on Google Cloud (Anthropic managed) does not support memory stores for self-hosted sessions either.

The restriction concerns only the self-hosted type. On either platform, a `cloud` environment, where Anthropic runs the container, attaches memory stores as usual, so the franchise can keep the memory by choosing `cloud` for this agent.